**`tool_calls` in `PostToolBatch` input**

`tool_calls` is the array that Claude Code's `PostToolBatch` hook receives on top of the common input fields. It describes every tool call in the batch, each with `tool_name`, `tool_input`, `tool_use_id` and `tool_response`. A `tool_response` contains the content of that call's `tool_result` block, as a serialized string or a content-block array. One entry looks like this:

```json
{
  "tool_name": "Read",
  "tool_input": {"file_path": "/.../ledger/accounts.py"},
  "tool_use_id": "toolu_01...",
  "tool_response": "1\tfrom __future__ import annotations\n2\t..."
}
```